**529 `overloaded_error` before any output with a JSON schema**

*First week with Claude structured outputs. A request with my JSON output schema returned a 529 `overloaded_error` and no text at all. Did I write the schema wrong?*

This error points at load, not at your schema's contents. The Claude API compiles a JSON output schema before Claude runs, and a request can get a 529 `overloaded_error` while the API is busy compiling schemas. Because that occurs ahead of Claude running, you see no output. Retry later.

Unsupported schema features show up differently, as a 400 error with details. Also note that on Claude Models on Google Cloud (Google managed) and Amazon Bedrock, a 529 can mean your organization used up its share of compile time.